`/doctor prompt-audit` is a Claude Code command, available in v2.1.283 or later, that you run in a session to have Claude check your instruction files for outdated or conflicting content.

```text
/doctor prompt-audit
```

Claude looks for problems such as instructions written for older models, references to files or commands that don't exist, and files that contradict each other. The output is a report of findings with proposed edits. Your files stay unchanged until you ask Claude to apply those edits.